**Support/Triage Diagnostic Capture**

"Support/Triage Diagnostic Capture" is a helpdesk scenario in the `probe-sdk` skill of the partner-built Zoom plugin, which lives in Anthropic's knowledge-work-plugins GitHub repository. It has three steps. The final diagnostic report from the Zoom Probe SDK is collected for helpdesk workflows. That report is attached to the support ticket to reduce reproduction time. It is also compared against a known-good baseline for the matching browser/OS cohort, meaning the group with the same browser and operating system.